`strandedness` is a required column in the nf-core/rnaseq samplesheet, and it accepts one of four values: `auto`, `forward`, `reverse` or `unstranded`. The version 3.22.2 reference in the nextflow-development skill of Anthropic's Bio-Research plugin recommends `auto`, which infers strandedness from the data. For explicit settings, that reference maps `forward` to TruSeq Stranded and dUTP protocols, `reverse` to ligation-based protocols, and `unstranded` to non-stranded protocols.

```csv
sample,fastq_1,fastq_2,strandedness
CONTROL_REP2,/path/to/ctrl2_R1.fq.gz,/path/to/ctrl2_R2.fq.gz,auto
```